A team building chart question-answering on Claude Fable 5.1 may find that operating a container is more overhead than the project can carry. Running the model as an agent with a container of raw images or videos and image-processing libraries is what yields the full vision benefit, yet skipping it does not mean giving up crop-and-zoom help altogether. An image-cropping tool supplied alone also improves the model's work on complex visuals.